# Questions and Answers: Fields and Paired Messages in Zoom Smart Embed

**Where is the Smart Embed Event Contract found, and what does it cover?**
It is a reference file inside the phone skill of the Zoom plugin for Claude, a partner-built plugin in Anthropic's knowledge-work-plugins GitHub repository. It catalogs the command messages and emitted event types of Zoom Smart Embed, then adds field-level reliability notes and a short set of security and resilience practices.

**Are `callId` and `callLogId` available at the same time?**
The contract places them at different stages. An integration sees `callId` early in the lifecycle of a call, whereas `callLogId` is found in events oriented toward completion.

**Can an event contain fields that my code was not written for?**
Yes. The contract states that additional flags can appear, and it gives `enableAutoLog` behavior fields as an example.

**How should a parser react to such fields?**
It should be permissive, in the contract's wording, toward new optional fields. In practice a permissive parser accepts an event even when the event includes an optional field that the parser does not know.

**Why do contact search and contact match seem to be listed twice?**
Each one has a name in both lists. Among the emitted events are `zp-contact-search-event` and `zp-contact-match-event`. Among the initialization and command messages are `zp-contact-search-response` and `zp-contact-match-response`.

**How can the paired contact names be kept apart?**
The ending settles it. A contact name that finishes with `-event` is emitted by Smart Embed, and one that finishes with `-response` is listed as a command message.